**Q: Longtime open-source Flink user here, now moving to Confluent Cloud. Am I right that the Streaming Skills Plugin treats Confluent's Flink SQL as a different dialect from Apache Flink's?**

You are right. The plugin's `confluent-cloud-flink-sql` skill writes and debugs Flink SQL intended to run on Confluent Cloud, and its listing says it does so while "enforcing the CC-vs-Apache-Flink (OSS) dialect boundary". CC stands for Confluent Cloud and OSS for open-source software, so the boundary lies between the SQL that Confluent Cloud runs and the SQL of open-source Apache Flink. One of the situations the listing gives for using the skill is a working directory that is a Confluent Cloud Flink workspace.